**`ant auth login --scope org:admin`**

The command below is one of two ways to get the OAuth access token with the `org:admin` scope that the beta Claude API endpoint List Service Account Workspace Members requires:

```bash
ant auth login --scope org:admin
```

The other way is a workload identity federation (WIF) rule. A token from either route can call `GET /v1/organizations/workspaces/{workspace_id}/service_accounts`, while an Admin API key cannot.